Sofia develops a remote music-lesson site. When a student switches the camera on, the teacher's page should show the picture, and when the camera goes off, the tile should disappear.

The Zoom Video SDK for Web announces this through `peer-video-state-change`, which fires when a peer's video turns on or off. Its payload is `{action: 'Start'|'Stop', userId}`, per the API reference in the Zoom plugin's video-sdk skill (anthropics/knowledge-work-plugins). With `client` as the `VideoClient`, `stream` as its media `Stream` and `quality` as a `VideoQuality` value, she writes:

```typescript
client.on('peer-video-state-change', ({ action, userId }) => {
  if (action === 'Start') stream.attachVideo(userId, quality);
  else stream.detachVideo(userId);
});
```

Three more video events are listed. `video-active-change` reports a changed video stream with `{state: VideoActiveState, userId}`. `video-capturing-change` reports a changed capture state with `{state: VideoCapturingState}`, and `video-dimension-change` reports new video dimensions with `{width, height, type}`.